**Added an `http.fetch` hook to our mod to restrict network calls. Now Claude Code gets 403s talking to the model.**

Your hook is denying Claude Code's own model requests, and when a mod's `http.fetch` hook does that, the requests fail with a 403. The hook has to recognize those requests and pass them on. Their `next.origin.plugin` is `engine` and their `next.origin.tier` is `core`, so return `next(e)` when both match, ahead of the code that denies:

```javascript
if (next.origin.plugin === 'engine' && next.origin.tier === 'core') return next(e)
```

Put that line in the hook itself and in any `.catch` handler attached to it, which is the function that runs when the hook throws. Both places need it to let the model requests through.